"Time to aha moment" is the phrase that one Claude customer case study uses for how quickly users get to the key insights from a meeting. In that account, summary generation became 50% faster after the product integrated Claude, and the shorter wait raised customer satisfaction significantly. The product in question is tl;dv, the meeting intelligence platform from a small European software company.